An admin who stops Compliance API recording for a week and then restarts it will not get back the activity that went unrecorded that week, since there is no way to recover it afterward. Stopping is possible for an organization admin in a standalone Claude Console organization (no parent organization) without Enterprise Frontier Safeguards. The control is the **Compliance API** toggle.